The `add_message` method on message params takes two kinds of input in Anthropic's beta Rust SDK for the Claude API: the message Claude returned, and a fresh `MessageParam::user("...")`. Chaining the calls produces the next turn. In this example `params` is the earlier request and `message` is Claude's reply to it.

```rust
let params = params
    .add_message(message)
    .add_message(MessageParam::user("And what about Spain?"));
let message = client.messages().create(&params).await?;
```

Skip adding a reply that is empty, refused or cut off in a tool call.